**Getting the reply text out of the last Claude API response**

When no more tools are requested, the chatbot still has to pull a readable answer from the blocks in `response.content`. The Claude Cookbook's Python customer service agent, published April 3, 2024, tests each block for a `text` attribute and keeps the first match:

```python
next((block.text for block in response.content if hasattr(block, "text")), None)
```

The second argument is the fallback, so a response without any text block produces `None`. The recipe prints and returns this value under the variable name `final_response`.